**Q: Are system prompts just a nice extra, or should I plan for one in a real product built on the Claude API?**

Plan for one. System prompts are essential when you want an application to behave consistently and appropriately for its intended purpose. A system prompt is a plain string, sent in the `system` parameter of `client.messages.create`, that guides how Claude responds, and it turns generic AI responses into specialized interactions suited to a role.

A math tutoring product shows the gap. With no system prompt, Claude gives a student the complete solution straight away. With one that casts Claude as a patient tutor who doesn't answer directly, Claude asks guiding questions, which is the behavior that product exists to provide.